**Q: My srt process on Linux got OOM-killed and left an empty file at a `denyWrite` path. The next run will tidy that up, I assume?**

It won't. Anthropic Sandbox Runtime (srt) creates empty mount points for `denyWrite` paths that are absent under a writable directory, and a process that dies without an exit event (`SIGKILL`, OOM) cannot remove them. Nothing removes them later, because they cannot be told apart from an empty file or directory of your own, or from the mount points of another process's sandbox that is still running. A later command simply finds a path that exists, binds it read-only like any other, and leaves it on the host. The leftover stays until you remove it yourself.